**What Anthropic does when a feature cannot avoid keeping data**

Minimal data, a short lifetime and customer control are Anthropic's design goals for any Claude API feature that necessarily stores something. In practice, nothing beyond the feature's technical needs is held, the purge happens on the shortest practical time to live (TTL), and Anthropic aims to let customers decide how long the data stays. Features with no need to store customer prompts or responses are a different case: they might be eligible for zero data retention, or ZDR.